# Reply to a colleague: why your filtered total looks too low

Hi Priya,

You asked why the query string below, sent to `GET /v1/organizations/analytics/usage` on the beta Usage and Cost Analytics API for our Claude Console organization, reports less than you expected.

```text
models[]=claude-opus-5-6&models[]=claude-sonet-5&actor_ids[]=apikey_01Rj2N8SVvo6BePZj99NhmiT
```

Your syntax is right: brackets on the filter name, and the filter repeated for every value. The two `models[]` values are joined with OR, and that result is joined to the `actor_ids[]` filter with AND. You can list as many as 100 values in one filter, and filters work even though you sent no `group_by[]`.

There are two problems. First, `claude-sonet-5` is a typo for `claude-sonnet-5`. The API won't reject a misspelled model name; the value simply matches no usage.

Second, `actor_ids[]` with a key ID selects only requests attributed to that key as the actor (the identity credited with a request). You want everything the key authenticated, no matter who gets the credit, and that is what `api_key_ids[]` selects.

You also mentioned wanting the work done in the Claude Console. Those requests carry no API key, so they have `api_key_id: null`. An empty entry in the key filter brings keyless usage in:

```text
models[]=claude-opus-5-6&models[]=claude-sonnet-5&api_key_ids[]=apikey_01Rj2N8SVvo6BePZj99NhmiT&api_key_ids[]=
```

Be aware that the empty entry covers more than Console requests. Calls made with a Workload Identity Federation token are keyless too, as is Claude Code usage after a sign-in without an API key.

Best,
Tomás